Claude Code, Anthropic's agentic coding tool, integrates with existing development workflows through terminal integration. Anthropic says teams can incorporate it into their current practices gradually. A team might start with specific tasks like testing or documentation and later expand to complete feature development. This guidance appears in the article "How to scale agentic coding across your engineering organization."